**`analytics.usage_report.list` and `analytics.cost_report.list` (Anthropic Python SDK, beta)**

`client.beta.organization.analytics.usage_report.list(**params)` maps to GET /v1/organizations/analytics/usage_report and returns `SyncReportPageCursor[BetaAnalyticsUsageReportTimeBucket]`. Alongside it, `client.beta.organization.analytics.cost_report.list(**params)` maps to GET /v1/organizations/analytics/cost_report and returns `SyncReportPageCursor[BetaAnalyticsCostReportTimeBucket]`. The Anthropic Python SDK keeps both methods in its beta namespace, and each yields a time bucket type as its item.

```python
usage_buckets = client.beta.organization.analytics.usage_report.list(**params)
cost_buckets = client.beta.organization.analytics.cost_report.list(**params)
```